The mgdb plugin for Claude supports two ways of finding a protein: looking it up directly by its sequence, or matching it to close known relatives. Once a protein is found, mgdb can show its family, its Pfam domains, the genes that neighbor it, nearby DNA and the samples it came from. These results come from mgdb's read-only database of proteins from genomes and metagenomes in public sequence archives.